The archive on a bicycle courier firm's server says 0.12.0, and the dispatcher-notes agent installed from it hasn't been touched since. A contractor hired to bring self-hosted Claude Managed Agents up to 0.20.0 asks how much work such an old release adds.

The releases in between don't need installing, but their changes stack up. A deployment on 0.14.0 or earlier makes the changes for 0.15.0 or earlier, such as the rename from `cma-onprem` to `cma-server`, plus an extra set. That set covers a required encryption key, web tools that are off by default, individually paused sessions that can run again, and new network defaults.

Because 0.12.0 is earlier than 0.13.0, the contractor also follows `CHANGELOG.md` in the 0.13.0 archive. A deployment on 0.13.0 or 0.14.0 skips that last step.